**With the thinking budget gone, can I shrink `max_tokens` to roughly the length of the reply I want?**

That risks truncation. Under adaptive thinking on the Claude API, `max_tokens` has to leave room for the thinking as well as the answer, so sizing it for the visible reply alone may be too tight. The sign is a response whose `stop_reason` is `max_tokens`. Two fixes are available: raise `max_tokens`, or lower the effort level that sets thinking depth.

Both settings appear in this Python request to Claude Sonnet 4.6:

```python
response = client.messages.create(
    model="claude-sonnet-4-6",
    max_tokens=16000,
    thinking={"type": "adaptive"},
    output_config={"effort": "high"},
    messages=[{"role": "user", "content": prompt}],
)
```

Check `stop_reason` across a sample of real requests before settling on a limit.